# Risk register: preserved thinking in a Claude service on Vertex

This service replays Claude's `thinking` blocks. The prefix check verifies that the conversation before each block is unchanged, and the field `prefix_mismatch_behavior` sets how a mismatch is handled. The service currently leaves it unset.

**Risk 1: hidden edits turn into errors.** On models other than Claude Opus 5.6, Claude Sonnet 5.6, Claude Fable 5.2, Claude Mythos 5.2 and Claude Mythos 5.1, a request with the field unset might or might not get a 400. History edits that nobody has noticed can therefore begin failing.
*Mitigation:* fix the edits, or set the field explicitly.

**Risk 2: a new project behaves differently.** For those same models on Vertex and Bedrock, the 400 applies to projects and accounts whose first use of Claude there was on or after August 31, 2026. Projects that started earlier might or might not get it.
*Mitigation:* record each project's first-use date, and assume no protection for older projects.

**Risk 3: a warning is read as approval.** `thinking_mismatch_allowed` means that the check was only recorded, which an unset field can cause. A later request can receive the 400 instead.
*Mitigation:* monitor these entries and trace the edit behind each.

**Risk 4: a rollback makes an incident worse.** If a release changed `system` or `tools` and conversations have since completed requests on the new version, their newest thinking was produced after that version. Reverting them to the older one makes that thinking invalid.
*Mitigation:* keep each running conversation on the `system` and `tools` of its last successful request, and apply the reverted version to new conversations. Safety changes and required deletions of secrets, injected text or personal data still reach running ones.